A freight tracking company prototyped its port-news agent in Python and now has to rebuild it twice: once for a Go backend and once for a PHP dashboard. The Python field names for site lists, location and page size turn up nowhere in either SDK.

The settings exist in Claude Managed Agents (beta header `managed-agents-2026-04-01`) under language-specific spellings.

| Python | Java, PHP | C#, Go |
| --- | --- | --- |
| `allowed_domains` | `allowedDomains` | `AllowedDomains` |
| `blocked_domains` | `blockedDomains` | `BlockedDomains` |
| `user_location` | `userLocation` | `UserLocation` |
| `max_content_tokens` | `maxContentTokens` | `MaxContentTokens` |
| `allowed_hosts` | `allowedHosts` | `AllowedHosts` |

The first four rows are fields on the `web_search` and `web_fetch` entries of the agent toolset. The last row belongs to the environment's networking settings. In C# and Go, the toolset's `configs` array is also capitalized as `Configs`, so the Go rewrite sets `AllowedDomains` inside `Configs`, while the PHP one uses `allowedDomains`.